**My async tool finished ages ago, so I expected compaction to work now. It still returns a 400. Doesn't the restriction end when the tool completes?**

No. The check looks at what is in `messages`, and the tool's actual state doesn't matter. With async tools on the Claude API, a `tool_result` block can have `status: "running"`. An on-demand compaction request (beta header `compact-2026-09-04`), meaning one that sets the `compaction` parameter to get a summary, returns a 400 error when its `messages` include a block with that status.

Waiting won't clear the error. The request is rejected for as long as the `status: "running"` block remains in `messages`, including after the tool has finished. Look through your history for such a block before you compact.